`claude_security_access_token_created` is a Compliance API activity type, found in the results of `GET /v1/compliance/activities`. It records that a user created a personal access token for the Claude Security API. The `token_id` field is the tagged ID of the new token, in a form such as "sctk_...". The optional `expires_at` field, a date-time string that can be null, says when the token expires. The token itself is never recorded.